**Q: I'm writing validators for a handful of FHIR R4 resources and keep second-guessing myself. Which fields does each one actually have to contain?**

The `fhir-developer-skill` in Anthropic's anthropics/healthcare repository lists the required fields for seven FHIR R4 resources:

| Resource | Required fields |
|---|---|
| Patient | none |
| Observation | `status`, `code` |
| Encounter | `status`, `class` |
| Condition | `subject` |
| MedicationRequest | `status`, `intent`, `medication[x]`, `subject` |
| Medication | none |
| Bundle | `type` |

Every other field on these resources is optional. On Condition, the skill states that `code` and `clinicalStatus` are among the optional fields, which leaves `subject` as the only requirement. Patient and Medication have no required fields at all, and MedicationRequest has the longest list, with four.